**Every request my app sends to Claude Opus 5.6 re-signs the link to the same PDF, so the URL string is different each time. Surely that counts as editing an earlier message?**

It doesn't. On models with preserved thinking, such as Claude Opus 5.6, changing an earlier message can invalidate the thinking after it, and the request then fails the prefix check and can get a 400 error. For a file sent by URL, though, the Claude API compares the bytes it fetched, not the address. A newly signed link that returns the same PDF leaves Claude's earlier thinking valid, so you can replace an expired link freely. The exception is content that changes behind the URL. In that case, send a `file_id` or base64 from the first request.